**I heard AI-generated media is completely off limits in Anthropic's directory. My MCP server makes diagrams and logos with an image model. Am I out?**

Not necessarily. The Anthropic Software Directory Policy does exclude Software that uses AI models to generate images, video, or audio, unless Anthropic expressly permits it in writing. That covers video generation and editing, speech-to-speech, text-to-speech, music models, and image models that aren't purely design focused, such as text-to-image, image editing, or people generation.

Design-focused image software is the permitted case. It must use AI models exclusively to create visual aids such as slides, diagrams, charts, UI mockups, logos, or other design assets. Your server may generate images within a design-only workflow, provided you don't offer standalone image generation as a service in Anthropic's products.